**Why does my agent lose its conversation when it lands on another node?**

*We've run a Claude Agent SDK service for a while, and whenever the cluster reschedules a pod, the session history vanishes. I figured the SDK kept transcripts somewhere central. Did we break something?*

Nothing is broken, because the default storage is local. The Claude Agent SDK writes session transcripts to the container's filesystem, under `~/.claude/projects/`, or in the `projects/` directory under `CLAUDE_CONFIG_DIR` when that variable is set. Those files don't survive a container restart, a scale-down, or a move to a different node.

To persist transcripts across hosts, pass a `SessionStore` adapter, the Agent SDK's session storage mechanism. In a shared container serving several tenants, give each tenant its own storage location, such as a separate key prefix in your adapter.